Every path that a ski-resort booking developer writes to pick through her list of agents assumes the outer wrapper of the response, and none of them selects what she wants. She runs `ant`, the Anthropic CLI that exposes Claude API resources as shell subcommands.

The mismatch comes from where `--transform` runs. The flag takes a GJSON path, a compact expression for selecting parts of a JSON document, and applies it to the response. On a list endpoint, `ant` applies the path to each item separately, not to the envelope around the items. The path therefore starts at one agent's fields:

```sh
ant beta:agents list --transform name --format jsonl
```

The exception is `--format raw`, where the path applies to the whole page. An explicit format matters at a terminal too: without `--format`, list commands open the interactive `explore` view, which ignores `--transform` on lists.